**Worked example: a federation rule for a Cloud Run service that calls the Claude API**

A Cloud Run service runs as `inference-worker@my-project.iam.gserviceaccount.com` and will authenticate to the Claude API through Workload Identity Federation (WIF). In WIF, a federation rule decides which Google identity tokens can be exchanged for a Claude API access token, and for which Anthropic service account.

Start by looking up the numeric unique ID of the Google service account, which appears in tokens as the `sub` claim. Substitute your own account's email:

```bash
gcloud iam service-accounts describe inference-worker@my-project.iam.gserviceaccount.com --format='value(uniqueId)'
```

Suppose the command prints `104892101234567890123`. That number goes in `claims.sub`, next to the address in `claims.email`:

```json
{
  "name": "gcp-inference-worker",
  "issuer_id": "fdis_...",
  "match": {
    "audience": "https://api.anthropic.com",
    "claims": {
      "sub": "104892101234567890123",
      "email": "inference-worker@my-project.iam.gserviceaccount.com"
    }
  },
  "target": {
    "type": "service_account",
    "service_account_id": "svac_..."
  },
  "workspace_id": "wrkspc_...",
  "oauth_scope": "workspace:developer",
  "token_lifetime_seconds": 600
}
```

Both claims are present on purpose. The email makes the rule readable, while the ID is never reused by Google. Should `inference-worker` be deleted and later recreated under the same address, the new account would carry a different `sub` and fail to match.

To test the rule, run this inside the workload. It requests a token from the instance metadata server and decodes the payload:

```bash
curl -sS -H "Metadata-Flavor: Google" \
  "http://metadata.google.internal/computeMetadata/v1/instance/service-accounts/default/identity?audience=https://api.anthropic.com&format=full" \
 | jq -rR 'split(".")[1] | gsub("-";"+") | gsub("_";"/") | @base64d | fromjson'
```

The output should show `iss` as `https://accounts.google.com`, `aud` as `https://api.anthropic.com`, and an `email` equal to the address in the rule.